**`Did you mean one of`: the accepted list inside the error**

`Did you mean one of` is the phrase in a Claude API 400 error that introduces the tool types the model accepts. It appears in the message that begins with the model and the refused type, as in this example for Claude Opus 5.5:

```text
'claude-opus-5-5' does not support tool types: computer_20251124.
```

The same message is returned for any Anthropic-defined tool type that a model doesn't support, so it isn't specific to computer use.